An IT lead at a furniture retailer has connected an inventory MCP server for all staff. Lookups should be effortless, stock adjustments should get a human check, and the purge tool should be off limits. Until now he has relied on a wiki page telling staff which prompts to accept.

Claude Desktop on 3P (third-party) can enforce this in managed configuration. Each entry in `managedMcpServers` can carry a `toolPolicy`, which sets the approval state tool by tool. Each tool is identified by its name as the server lists it, and takes one of three values: `"allow"`, `"ask"` or `"blocked"`. With example tool names:

```json
"toolPolicy": {
  "lookup_stock": "allow",
  "adjust_stock": "ask",
  "purge_records": "blocked"
}
```

In tasks, the lookup now runs without a prompt, every adjustment Claude makes needs approval, and the purge tool is removed from Claude's session.